**Business rules in the Millentic connector**

The Millentic connector's listing in the Claude marketplace says that Claude remembers business rules the user teaches it. The example it gives is what counts as revenue. The stated purpose is that answers stay consistent across conversations. This is the listing's claim about Claude working through the Millentic connector, which brings a company's business data into Claude.